During a review of a Sign in with Claude app (beta), redirect URI edits in the Claude Console carry two conditions. First, the homepage must be on a proven domain, one verified by a DNS TXT record, whatever the edit is. Second, every new URI must be on a proven domain as well, unless it's local (`localhost`, `127.0.0.1`, or `[::1]`). URIs that were already registered need no proof.